**Repeated bad calls while building a tool**

If testing against the Claude API keeps producing invalid tool calls, look first at what your tool definitions tell Claude. The usual cause is that Claude did not have enough information to use the tool, and the development-time remedy is writing more detailed `description` values. A second measure addresses the shape of the input: when every completed call has to conform to the tool's `input_schema`, the JSON Schema for its parameters, add `"strict": true` to the definition. That setting enables strict tool use.